An intern on an orchestra's program-notes generator proposes raising every timeout "just in case," including the longest Microsoft Entra token lifetime that Anthropic will accept. The service runs on Azure Kubernetes Service (AKS) with Entra Workload Identity and reaches the Claude API through Workload Identity Federation.

That limit usually needs no change. AKS pods obtain Entra tokens through the `client_credentials` grant, and those tokens default to a lifetime of 60 to 90 minutes. The **Microsoft Entra** tile of the Claude Console's **Connect workload** wizard creates the federation issuer (the record for the tenant) with `max_jwt_lifetime_seconds` at `7500`, a little over 2 hours, which covers that range.

Two things can lengthen the tokens: a tenant token-lifetime policy and Continuous Access Evaluation (CAE). If a decoded token's `exp` minus `iat` exceeds 7,500 seconds, the team raises the value to match. A longer limit keeps a leaked token exchangeable longer.